The Feature Factory is a self-learning development system that Michael Carpenter of Twilio built with Claude Code. A user gives it a brainstormed idea, and the idea passes through a pipeline of specialized subagents, each handling one stage of the work: architect, spec, test generation, development, review and documentation. What comes out of the pipeline is a set of specs, tests, working code and documentation.